**Q: The `description` on a memory store is just a label for my team, right? I was going to put a ticket number in it.**

No, Claude reads it. In Claude Managed Agents (public beta as of April 2026), a memory store is a container of text files where the agent keeps notes between sessions, and its `description` is rendered into the agent's system prompt whenever the store is attached. Use the field to tell Claude what the store is for. A ticket number would give the agent nothing useful, while a description like the one in this Python SDK call explains what belongs there:

```python
store = client.beta.memory_stores.create(
    name="Shopper Preferences",
    description=(
        "Personal shopping preferences for a single customer: "
        "sizes, style, budget, favorite brands, and materials to avoid."
    ),
)
```